Neither Microsoft nor Anthropic receives extra access to your content when you turn on logs for Claude in Microsoft Foundry. The limit on their access is what billing and service operation require, and enabling logging does not extend it. The place where you set this up is your Azure subscription, which holds the configuration for Azure's logging services.